**Should my Inference hooks server fail on an unknown `tool_info.type`?**

*I modeled it as a strict enum of four values and throw on anything else.*

Loosen that. In the tool call frames that Inference hooks (Claude Enterprise only) send to your AI security server, `tool_info.type` says who runs or provides a tool. Its values today are `"platform"`, `"application"`, `"third_party"`, and `"client"`, but additional ones might appear. When you meet a value you don't recognize, respond with a normal allow or deny verdict instead of an error.

Your code also shouldn't count on any companion field, such as `tool_type` or `origin`, being present with an unfamiliar type. Parse `type` as a plain string and send unknown values down a default policy branch.